**We're tax-exempt, but our Claude invoice included tax. How do we fix that?**

Submit your tax exemption certificate through Anthropic support. That one submission gets you a refund and applies the exemption to future invoices.

The tax exemption goes through a different channel from nonprofit verification. Verification of nonprofit status for Claude's Team and Enterprise nonprofit pricing runs through Anthropic's partner Goodstack, while the tax exemption certificate goes to Anthropic support. If your nonprofit has been verified and you want the exemption as well, send the certificate to support.